While Claude is reading a feed supplier's web page and asking for herd weights from the farm's records, a dairy farmer taps in one more detail: three cows were sold yesterday. The app's developer wants to send that note along with the weights.

The Claude API doesn't allow it in that message. This turn mixes a server tool (`web_fetch`, run by Anthropic) with a client tool (the weight lookup, run by the app). The user message answering the client tool may contain only `tool_result` blocks, one for each `tool_use` block:

```json
{
  "role": "user",
  "content": [
    {
      "type": "tool_result",
      "tool_use_id": "toolu_01PjgRJLbXrXEMZwDNYLnBqk",
      "content": "Average weight: 612 kg"
    }
  ]
}
```

Text placed before or after the results makes the request fail. Hold the farmer's note in the app until the turn completes, then send it to Claude as a separate user message.